Some time ago, the maintainer of a Go chat-moderation service for a gaming community got tired of a credential warning cluttering the logs. He switched the Claude client to the silent variant of the configuration option. Now, upgrading the library, he wonders whether dropping that variant will bring the noise back.

It won't. In the Anthropic Go SDK v1, `option.WithConfigQuiet` suppressed a warning that the SDK logged about credentials. The Go SDK v2, which uses API version `2026-10-21`, no longer has that warning. As a result `option.WithConfigQuiet` does the same thing as `option.WithConfig` and is deprecated.

He can replace each `option.WithConfigQuiet` with `option.WithConfig` and get identical behavior in v2. `option.WithConfig` is a credential option, so it should be the only one passed to `anthropic.NewClient`. Adding another, such as `option.WithAPIKey`, makes every request from that client fail.